Claude Security became available in public beta for Enterprise on April 30, 2026, according to a changelog entry Anthropic published that day. The release opened the product to every Claude Enterprise organization. Claude Security is a tool that scans code for vulnerabilities and proposes fixes for them, and the entry labeled it Beta, filed under the Security department and the Enterprise account type.